During online music workshops, the instructor shares her screen and plays clips from it. The programmer maintaining the workshop's Windows app wants to handle the sound of those clips apart from the students' voices.

The Zoom Video SDK for Windows has a callback for this. On the delegate interface `IZoomVideoSDKDelegate`, `onSharedAudioRawDataReceived(AudioRawData* data)` delivers shared audio, the audio that comes from a screen share with audio. The "Raw Audio Capture" example in the Zoom plugin, found in Anthropic's knowledge-work-plugins repository, describes it as separate from participant audio and leaves the method body for the developer to fill in:

```cpp
// Shared audio (from screen share with audio)
void onSharedAudioRawDataReceived(AudioRawData* data) override {
    // Handle shared audio separately if needed
}
```

The programmer puts the clip handling in this override, while the combined audio of all participants keeps arriving through `onMixedAudioRawDataReceived`.